Suppose a build has to write outside the folder where Claude Code was started, or must download from a package registry you haven't allowed yet. Under default sandbox limits, the write can fail and the connection can trigger a prompt. You can widen the limits to fit the work by allowing specific folders, websites, and programs. That configuration follows enabling Bash sandboxing with the `/sandbox` command in Claude Code on macOS, Linux, or WSL2, and "Set up Bash sandboxing" in the Claude Code docs covers it. The sandbox can catch mistakes but does not act as a security boundary.